**How rules reach people who only use the desktop app**

Half of the analysts at Olu's publishing company never open a terminal. He has restricted models and tools in the company's Claude apps gateway, a self-hosted service that enforces policy by identity provider group, and wonders how those limits get to staff working in Claude Desktop.

Claude Desktop runs its tabs on embedded Claude Code sessions, and their model requests go through the gateway. The gateway serves the app a configuration at `/user/bootstrap`, and Claude Desktop builds policy from it and hands that policy to each session.

The configuration contains the model allowlist, the disabled tools, and the egress allowlist, all derived from the `cli` or `code` block of the policy that matches the user. It also includes the `desktop` overlay. Olu notes one requirement: machines that only run Claude Desktop need `parentSettingsBehavior: "merge"`, or Claude Code can ignore what the app passes.